**Q: 2L, I can handle facts and holding. What are the harder question types in `/law-student:cold-call-prep`?**

Three categories remain in this skill from the Law Student plugin (anthropics/claude-for-legal): reasoning, application and policy.

Reasoning questions ask why the court decided as it did, which arguments it rejected, and whether there was a dissent and what it argued.

Application questions, or hypos, ask whether the outcome stays the same if a fact changes, how the case compares to a prior case in the syllabus, and what the limiting principle is ("Where does this rule stop?").

Policy/theory questions ask what policy the court is protecting, whether the rule makes sense, and what alternative approaches exist.